The firewall you place around a self-hosted sandbox in Claude Managed Agents (beta) limits the sandbox's own traffic, and its reach ends there. It puts no limit on the MCP servers that an agent declares. Since the firewall won't filter them, go through those servers yourself, and include in that review any MCP servers your application sets for an individual session.